**Q: I'm new to a neuro lab, and someone told me Claude Science can fetch both neuron shape data and brain imaging datasets. Is that true?**

Yes. Claude Science lists two skills in its neuroscience group, and they match those two needs. These skills are pre-built Python code that lets Claude query a public database when they are enabled.

For neuron shape, `neuromorpho-database` retrieves neuron morphology reconstructions and morphometrics from NeuroMorpho.Org, selected by species, brain region or cell type. For imaging and recordings, `openneuro-database` finds and pulls datasets from OpenNeuro. Those datasets are BIDS-formatted, and the skill covers MRI, fMRI, EEG, MEG and PET.